**Reading a 403 from a service account update in the Claude API**

When a request to update a service account (a named non-human identity in an organization) fails with HTTP 403, look in the response body at `error.details.error_code`. The value listed for that status on this method is `sandbox_egress_restricted`. Error handling should also allow for the general HTTP errors, which any method may produce. The method in question is the Claude API's beta Update Service Account endpoint.